**Output contract: region detections from Claude for a document-layout service**

This contract defines what downstream code receives when the service asks Claude to locate and label image regions.

**Scope.** Claude can return bounding boxes for tables, form fields, chart elements and UI components, which serves OCR pipelines, form extraction, chart parsing and UI element location.

**Format.** Responses are JSON, produced by defining a schema with structured outputs, the Claude API feature used to get machine-readable results in place of prose. The service's schema describes an object with a four-number array for each detected element. The field names below are the service's own choice.

```json
{
  "elements": [
    {"label": "table", "box": [84, 310, 860, 742]}
  ]
}
```

**Meaning of `box`.** The array is `[x1, y1, x2, y2]` in pixels of the image Claude processed. The first pair, `(84, 310)`, is the top-left corner and the second, `(860, 742)`, is the bottom-right corner. Measurement starts from `(0, 0)` at the image's top-left. Larger x means farther right and larger y means farther down, so this table is 776 px wide and 432 px tall. The prompt states this format explicitly, since doing so improves coordinate accuracy.

**Accepted input.** Only images are sent for detection. PDFs are rasterized to page images by the service and pre-resized to the size Claude will process. They are not passed through Claude's PDF support, which renders pages server-side at dimensions the caller can't control, leaving no reliable mapping back to the page.

**Accuracy.** Claude's spatial reasoning has limits, so well-formed boxes can still be misplaced. Any new document type is spot-checked visually, with boxes overlaid on sample pages, before it is processed at scale.